Late on a Friday, Wei, the founder of a three-person app studio, needs to give a new technical lead admin rights in the studio's Claude Platform team space. He has a terminal open and would rather not write a program for a one-off change.

A single curl request to the Claude API's Create Workspace Member endpoint does it. The endpoint adds a user to a Workspace with a chosen role. Wei sets `WORKSPACE_ID` to the Workspace's ID and `ANTHROPIC_API_KEY` to his key, then runs:

```bash
curl https://api.anthropic.com/v1/organizations/workspaces/$WORKSPACE_ID/members \
    -H 'Content-Type: application/json' \
    -H 'anthropic-version: 2026-10-21' \
    -H "Authorization: Bearer $ANTHROPIC_API_KEY" \
    -d '{
          "user_id": "user_01WxYzAbCdEfGhJkMnPqRsTu",
          "workspace_role": "workspace_admin"
        }'
```

He replaces the sample `user_id` with the lead's User ID. The value `workspace_admin` makes the lead a workspace admin, and the key travels in the `Authorization` header as a Bearer token.